**Planning memo: estimates and rollout for our Claude Opus 4.6 research agent**

To: platform and finance leads
Subject: moving the agent's Messages API calls to Claude Opus 5.6

**Cost model.** Claude Opus 5.6 is cheaper per token than Claude Opus 4.6, but we can't simply apply the new rate to last month's token totals. The same text may count as more tokens, so our estimates and our configured limits both need headroom. Projects on Claude Opus 4.5 or Claude Opus 4.1 face the same adjustment.

**Tuning work.** Three tasks come with any move to Claude Opus 5.6, and we've scheduled time for each: compare results across several effort levels, reconsider the output token limit, and review the prompts. We'll also set the effort level explicitly in our requests.

**Experiment.** The agent does multistep agentic work, so we'll try task budgets. They're a beta feature, suggested for teams arriving from Claude Opus 4.8, 4.7, 4.6, 4.5 or 4.1.

**Refused requests.** We need a plan for the cases where Claude Opus 5.6 refuses, and a fallback in place before launch. This is standard for every starting model.

**Rollout.** We call the Claude API directly and our volume is heavy, so traffic will shift to `claude-opus-5-6` a portion at a time, not in a single cutover.

**Decision requested.** Please approve a revised token estimate once the effort comparison is finished, since that comparison comes before we choose the settings we'll run.